**The session's file list can lag behind `idle`**

The file list of a Claude Managed Agents (beta) session may not be complete at the moment the session goes `idle`. An output file written at the end of the last turn can take a few seconds to appear in it. Because deleting the session is permanent and erases session-produced files, confirm that the expected files are listed, download them, and only then delete.